# Code review: recognizing your own MCP server in a `PreToolUse` hook

This review covers a helper in an application built on the TypeScript Agent SDK. The application registers an in-process Model Context Protocol (MCP) server named `inventory`, and the helper is meant to tell a `PreToolUse` hook whether a tool comes from that server.

```typescript
// Submitted
function isOwnTool(toolName: string): boolean {
  return toolName.startsWith("mcp__inventory__");
}
```

**Blocking: the check trusts a name.** Neither the `mcp__<server>__` tool-name prefix nor the server's `name` is a basis for trust. Use `source` on `McpServerProvenance`, the type that says where a server's definition came from. The value `sdk` marks an in-process server that the application registered. Only the SDK host application can register one, so a configured server never reports `sdk`, whatever it is called.

```typescript
// Suggested
type McpServerProvenance = { name: string; source: string; built_in?: true };

function isOwnTool(server?: McpServerProvenance): boolean {
  return server?.source === "sdk";
}
```

**Where the argument comes from.** The `PreToolUse` hook input carries this object as `mcp_server`, while the `CanUseTool` options carry it as `mcpServer`. Both leave it out for tools that don't come from an MCP server, which is why the parameter is optional. The fields need Agent SDK v0.3.274 or later.

**Keep the strict equality.** Besides `sdk`, `source` can be `plugin` or a configuration scope such as `user` or `project`, and the set is open. An unfamiliar value must count as a configured source and never as `sdk`. A comparison with `"sdk"` handles that case, while a list of known untrusted values would miss it.

**Also fix the prompt text.** If the approval dialog shows `name` for a server whose source isn't `sdk`, escape it first, because it is untrusted text.